The foundational literacy flag is a warning that the `k12-lesson-differentiation` skill adds to ELA teacher plans for grades K–5 when it applies. It states: "If students cannot read this text aloud fluently, comprehension scaffolds will not close the gap — the prerequisite need is decoding/fluency intervention delivered separately." The flag also sets the role of reading the text aloud to students: "Read-aloud is an appropriate access bridge while that support is in place, not a substitute for it."